Customers of a bike rental app say their booking confirmations look wrong, and Dele, the developer on call, cannot tell whether his code sent bad data or something else happened. He needs to see exactly what the app sent to the email service and what came back.

The Resend connector for Claude includes a Logs capability for this kind of question. It can list and inspect Resend API request logs, including full request and response bodies. Dele asks his AI agent in plain language to list the API request logs and to inspect the entry for a faulty confirmation. Because the log includes the full request body, he can read what his app submitted to Resend, and the full response body shows how Resend answered.